**I listed all our user profiles in Python and `programs.efs` is `None` on every one. Does that mean nobody has Enterprise Frontier Safeguards approval?**

No. That `None` says nothing about approval, because listing user profiles on Claude Platform doesn't fill in the Enterprise Frontier Safeguards (EFS) field. A list returns `programs.efs` as `null`, which Python and Rust show as `None`, Ruby as `nil`, and Java as `Optional.empty()`.

To get a real value, retrieve each customer's profile separately:

```
GET /v1/user_profiles/{id}
```

Checking many customers therefore takes one retrieval per profile, and only those responses tell you a customer's EFS status.